# Self-check: five true-or-false statements on Claude Managed Agents model changes

Test each statement about Claude Managed Agents (beta), then read the explanation. An *advisor* is a second model that an agent consults, and a *session override* is a model supplied when a session is created.

**1. "Only the agent's main model matters for retirement."**
False. If an agent version uses a retired model as either its model or its advisor model, creating a session with it returns a 400 error. Update the agent, resend the model settings worth keeping, and switch any version pin used at session creation to the new version.

**2. "An agent whose model is retired can still run a session through an override."**
True, as long as the override names a supported model, which then takes the place of the agent's retired model for that session. Naming a retired model, whether on an agent or in an override, gets a 400 error.

**3. "For a `coordinator` block, sending just the advisor is enough."**
False. When the retrieved agent's `multiagent` block has type `coordinator`, send the entire block back with the advisor's new model in it. Anything omitted falls to its default.

**4. "My client can always read what the advisor said."**
False. Some advisor models give the agent the full advice while the client gets only a placeholder. A new agent model might pair only with an advisor of that kind, so check how consultations work before changing either model if your code reads the advice.

**5. "A model change made outside Terraform survives the next apply."**
False. For an agent managed by the Terraform provider, `terraform apply` changes the model back unless the new `model` object is in the agent's resource.